Pacing looked solved for a translation agency's transcript importer: one counter, capped safely below 600 calls a minute. It worked while the importer collected only work done on translators' desktops. The developer now plans to add work that ran in the cloud and wonders whether the same counter is enough.

One counter is not enough. In the Compliance API, every `/v1/compliance/*` endpoint shares 600 requests per minute for each parent organization, but the two session families differ beyond that. Local session endpoints, which return transcripts of sessions on users' machines, count only against the shared limit. Remote session endpoints, which cover sessions such as Cowork started on claude.ai web or mobile, carry a second request budget in addition to it.

The importer should keep its global counter for all calls, pace remote session calls separately, and handle 429 Too Many Requests responses. Both families serve Claude Enterprise data only.